**Q: Setting up a scoring pipeline for a Claude prompt sounds expensive. What's the tradeoff?**

You are right that it isn't free. Running a prompt through an evaluation pipeline, which scores the prompt with automated tests, and then iterating based on that objective data requires more work and more cost upfront than lighter testing. What you get in return is much more confidence in the prompt's reliability. The cheaper alternatives are testing once or testing a few times with small tweaks. Testing once carries a significant risk of breaking in production, and a few tweaks still leave you open to user behavior you didn't anticipate.